`auto` is the `tool_choice` type in Claude tool use that leaves the decision about calling a tool to the model. Under this setting Claude may answer a message directly or may call one of the tools listed in the request. It is the default behavior when working with tools, and it can also be set explicitly. In the Anthropic Python SDK, the explicit form is this argument to `client.messages.create`:

```python
tool_choice={"type": "auto"}
```